A trip-planning agent sends the same lengthy list of function descriptions with every call. The developer wants the list reused and is about to tag every function individually.

One marker is enough. Prompt caching on the Claude Messages API stores a prompt prefix, and tool definitions are cached by placing `cache_control` on the last tool in the `tools` array. Every tool before it, plus that tool, is cached as a single prefix. The field sits beside `name`, `description` and `input_schema`, outside the schema. This shortened request shows the placement:

```json
{
  "model": "claude-opus-5-6",
  "max_tokens": 1024,
  "tools": [
    {
      "name": "get_weather",
      "description": "Get the current weather in a given location",
      "input_schema": {
        "type": "object",
        "properties": { "location": { "type": "string" } },
        "required": ["location"]
      }
    },
    {
      "name": "get_time",
      "description": "Get the current time in a given time zone",
      "input_schema": {
        "type": "object",
        "properties": { "timezone": { "type": "string" } },
        "required": ["timezone"]
      },
      "cache_control": { "type": "ephemeral" }
    }
  ],
  "messages": [{ "role": "user", "content": "What is the weather and time in New York?" }]
}
```

Here `get_weather` is covered by the marker on `get_time`.